Claude Fable 5 has three model ID forms, depending on the platform that serves it. The plain form is shared by five platforms, and each Amazon Bedrock option has its own prefixed form.

| Platform | Model ID |
| :---- | :---- |
| Claude API | `claude-fable-5` |
| Microsoft Foundry | `claude-fable-5` |
| Claude Platform on AWS | `claude-fable-5` |
| Claude Models on Google Cloud (Google managed) | `claude-fable-5` |
| Claude Models on Google Cloud (Anthropic managed) | `claude-fable-5` |
| Amazon Bedrock | `anthropic.claude-fable-5` |
| Amazon Bedrock (bedrock-runtime) | `global.anthropic.claude-fable-5` |